**We're a Java and Ruby shop. I assumed SPIFFE login to the Claude API only works from Python or Go. Is that right?**

It isn't. Python and Go have mature SPIFFE Workload API clients, but Workload Identity Federation through a token file works in every Anthropic SDK language. Obtain the JWT-SVID, the signed token holding your workload's SPIFFE ID, using your runtime's Workload API client or the command `spire-agent api fetch jwt`. Save the token to a file and point `ANTHROPIC_IDENTITY_TOKEN_FILE` at that path.

Set `ANTHROPIC_FEDERATION_RULE_ID`, `ANTHROPIC_ORGANIZATION_ID`, `ANTHROPIC_SERVICE_ACCOUNT_ID` and `ANTHROPIC_WORKSPACE_ID` as well. The SDK rereads the file for each token exchange. For your Java services the file is the route to use, because the Java SDK doesn't accept a token provider.